Judges at a science fair review projects in an app that sends Claude three documents per entry, the last one being a lab log divided into dated pieces. A new developer must make the app scroll to the log entry behind each statement, and finds this object in a saved Messages API response:

```json
{
  "type": "content_block_location",
  "cited_text": "These are important findings.",
  "document_index": 2,
  "document_title": "Custom Content Document",
  "start_block_index": 0,
  "end_block_index": 1
}
```

This is how Claude API citations point into a custom content document, where the developer supplies a list of text blocks and each block is one citable chunk. `document_index` 2 means the third document in the request. `start_block_index` is 0-indexed and `end_block_index` is exclusive, so the range 0 to 1 covers the first block only. The app should scroll to the first log entry and leave the second unmarked.